**`hold_key` in the Claude API beta computer toolset**

`hold_key` is a keyboard action in the computer toolset of the Claude API's beta Messages reference. It holds down a key or key-combination for a specified duration, and its input type is `BetaComputerHoldKeyInput`. The action uses the same key syntax as the toolset's `key` action, where "+" combines modifiers with a key, as in "alt+Tab". The `id` below is a placeholder.

```json
{
  "type": "tool_use",
  "id": "example_id_3",
  "name": "hold_key",
  "toolset_name": "computer",
  "input": { "text": "Right", "duration": 3 }
}
```